A reviewer finds no stress-test figures in a client's review and wants the reason. The portfolio-rebalance-review skill in Anthropic's Claude for Financial Advisors plugin gives Claude two verbatim lines to say in place of its report of what was saved. When the advisor didn't agree to the save: "[platform]'s risk and stress-test analytics aren't in this review: they run only on a saved portfolio, and nothing was saved there without your OK." When the security search failed: "[platform]'s risk and stress-test analytics aren't in this review: its security search failed, so no position could be keyed and nothing was saved." These two lines are the only places the review says why the analytics are missing. "Nothing was saved" alone is not enough, because it leaves the reason out.